`claude-security` is the first job in the sample pull request workflow for the Claude Security plugin for Claude Code in GitHub Actions, saved as `.github/workflows/claude-security.yml`. When this job fails, the merge is blocked only if the job has been made a required status check. The job fails in every case except two: the verdict is `pass`, or the run passes without a verdict, which is reported as `skipped`.